Different parts in a single customer package can properly have different dates and quantities, so these values are stored line by line on one intake form. However many attachments arrive with a request for quotation, they make up a single inquiry with multiple line items and are not split into separate inquiries. A request that revises a previous one gets linked to it instead of duplicated. Claude applies these rules under the customer-inquiry-intake skill in Claude for Manufacturing.